An engineer at a solar-proposal software company has inherited the Claude API account from a founder. She has been digging through old email threads to find out whether the company ever arranged for its data not to be retained.

The Claude Console answers this faster. The arrangement is called Legacy ZDR (zero data retention), and a platform needs it if it separates end-customer traffic by workspace. To see whether the organization has it, check a new workspace's setting on the Data retention page at https://platform.claude.com/data-controls/retention. An organization without Legacy ZDR has standard data retention on its workspaces.

If the new workspace shows standard retention, accepting the **Platform Zero Data Retention terms** won't change it alone. Her next step is to ask the company's Anthropic account team about getting Legacy ZDR, before she splits eligible solar installers' traffic from everyone else's.